Anthropic's outbound IP addresses matter to any AWS environment that limits AWS KMS access by IP address. Such a restriction must allow those addresses before customer-managed encryption keys (CMEK) are set up for Claude Platform or Claude Enterprise. This is an AWS-side prerequisite, alongside the ability to create keys and set their key policies.